# Design note: two claude.ai admin pages that affect Claude Code plugins

**Context.** A company has a Claude Enterprise organization on claude.ai. Some developer laptops are enrolled in MDM (mobile device management) and others are not. The platform team wants to control which plugins Claude Code installs and allows on all of them. Two pages in claude.ai's **Organization settings** look relevant, and they do different jobs.

**The plugins page.** Here an administrator turns plugins on for members' claude.ai accounts. Claude Code receives those plugins as synced plugins.

**The Managed settings page.** Located at **Organization settings > Claude Code > Managed settings** (claude.ai/admin-settings/claude-code), this page accepts JSON that is delivered as server-managed settings. It is one of three ways to deliver managed settings, the policy that governs which plugins Claude Code installs and permits across an organization's machines. The other two are MDM policies and a managed settings file.

**Decision.** The team will put its plugin policy in server-managed settings, for two reasons:

- Most organization-level plugin controls in Claude Code take effect only from managed settings, so the policy has to live in a managed source.
- Server-managed settings are the recommended mechanism for a Claude for Teams or Enterprise organization whose devices aren't all under MDM, which describes this company. An organization that doesn't meet both conditions should use an MDM policy or the managed settings file.

**Consequence.** Editing server-managed settings requires an Owner role in the Claude organization, so an Owner must enter the plugin JSON and any later change to it.